**Where the research desk's team and knowledge come from**

The equity research desk in Anthropic's research-desk workshop (cwc-workshops on GitHub) needs analysts, instructions and somewhere to keep long-term knowledge. It gets a financials extractor specialist, a risk analyst specialist, a filing analyst coordinating the two, a Skill, and the `desk-memory` memory store, which every session mounts as a filesystem. These Claude Managed Agents resources persist and carry versions, so `desk.json` on the local machine stores nothing but their ids. They are all created by one click on the Setup tab, on the button labelled "Staff the desk".